Devon maintains a JavaScript design system and once wrote a broad standing approval so that his coding assistant could run any package without stopping. Since updating, the approval seems to have no effect in one mode, and he asks why.

His approval is an allow rule in Claude Code:

```
Bash(pnpm dlx *)
```

Claude Code 2.1.327 changed auto mode, one of its permission modes, to ignore more allow rules that run any package, and this rule is one of them. The release also extended the behavior to path or version forms of rules that auto mode already ignored, such as `/usr/bin/npm run:*`, which spells the command with a full path. For these commands the safety check decides, not the allow rule. In auto mode, then, Devon's `pnpm dlx` commands go ahead or not according to the safety check, even though his rule matches them.